**One type for browser, computer and general tool calls**

Tool use blocks in the Claude beta Messages API can describe a browser action, such as `BetaBrowserNavigateToolUseBlock`, a computer action, such as `BetaComputerKeyToolUseBlock`, or a tool call in the general form. Browser actions are gathered under `BetaBrowserToolUseBlock`, computer actions under `BetaComputerToolUseBlock`, and the general form is `BetaToolUseBlock`. The union that covers all three of these types is named `BetaToolsetToolUseBlock`.